A senior associate inherits an enforcement response from a colleague on leave. She needs to learn who the parties are, what was decided and when, and where earlier drafts ended up.

In the regulatory-legal plugin of Anthropic's claude-for-legal repository, the matter-workspace skill gives each matter a folder with a fixed layout:

- `matter.md` records the client, counterparty, matter type, key facts and overrides.
- `history.md` is a dated log of events, decisions, drafts and reviews.
- `notes.md` holds free-form working notes.
- `outputs/` is an optional subfolder for skill outputs on that matter.

She can read `matter.md` for the parties and facts, then `history.md` for the sequence of decisions, then `notes.md` for her colleague's working notes. Because `outputs/` is optional, the folder may not contain it.